Summary, Detail and Risks are the three sheets of a spreadsheet that accompanies a cash flow forecast delivered in chat. The file is in XLSX format and its name ends with a date, as in the sample `cash-flow-snapshot-2026-04-23.xlsx`. This workbook is one of the outputs in the worked example of cash-flow-snapshot, a skill in Anthropic's Small Business plugin.